**Migration plan: from an in-house sync script to Terraform for Claude Tag**

**Background.** For a while our team ran its own pipeline, which synced Claude's Slack settings from version control with the Claude Tag API (beta, for Claude Enterprise organizations). That is the right approach for anyone who operates such a pipeline. We are retiring ours. Our other configuration has moved to Terraform, which manages systems from configuration files, and reviewers want a plan in front of them before Claude's settings change. Anthropic's Terraform provider gives Slack changes the same review path as infrastructure.

**Phase 1: sort the channels.** Look up each Slack channel with the Claude Tag API.

- Not returned: write a fresh `anthropic_beta_claude_tag_slack_channel` resource.
- Returned: the channel is already set up. It needs an import, or a resource that lists every setting we intend to keep, because the first apply clears unlisted stored settings beyond recovery.

We will import every returned channel.

**Phase 2: import.** Find the channel's `slch_` ID (Claude Tag's ID, not Slack's) and add an `import` block with no resource block beside it:

```hcl
import {
  to = anthropic_beta_claude_tag_slack_channel.design
  id = "slch_011CZkZmRt4vNq8sHbYw2KdX"
}
```

Then let Terraform write the resource:

```
terraform plan -generate-config-out=channel.tf
```

The new file `channel.tf` contains a resource block filled with the stored settings. A channel owner reads it over, we run `terraform apply`, and the `import` block can then be deleted.

**Phase 3: the workspace.** The procedure is identical, except that `to` is an `anthropic_beta_claude_tag_slack_workspace` address and `id` is the `slws_` ID from List Slack Workspaces.